**Which environment variable holds the Bedrock token for the Python SDK?**

*Container can't sign with AWS credentials. Have a token. Variable name?*

The name is `AWS_BEARER_TOKEN_BEDROCK`. Setting it is how you supply a bearer token (AWS's Amazon Bedrock API key) when calling Claude in Amazon Bedrock through the client SDK. For Python, install the Bedrock extra and export the variable:

```bash
pip install -U "anthropic[bedrock]"
export AWS_BEARER_TOKEN_BEDROCK="<token>"
```

The IAM identity whose permissions the token carries needs `bedrock-mantle:CallWithBearerToken` and `bedrock-mantle:CreateInference`. Bearer tokens are the least preferred authentication path, so sign with temporary AWS credentials wherever your software can.